Some questions crash a knitting-pattern helper and others don't. Its Python code grabs the first item in the response's `content` and reads the text. "How many stitches in a dozen?" works, yet a harder question about resizing a sweater breaks it.

The model is `claude-opus-5-6`, which has thinking on by default, so a Claude Messages API response can take two shapes. One has a `thinking` block with a `signature`, followed by a `text` block:

```json
"content": [
  {"type": "thinking", "thinking": "", "signature": "EosnCkYICxIMMb3LzNrMu..."},
  {"type": "text", "text": "C"}
]
```

The other has only the `text` block, because Claude might skip thinking on a simple question. No fixed index suits both, so the code picks the block by its `type`, where `message` is the response from `messages.create`:

```python
reply = next((b.text for b in message.content if b.type == "text"), None)
```